`inferenceBedrockRegion` is a managed-configuration key in Claude Desktop on 3P that sets the AWS region for the Bedrock runtime endpoint. Its value is a string, the app displays it as "AWS region", and it has been available since version 1.2581.0. It belongs to the Bedrock group of Connection settings and also works with the Admin Console.